`inputSchema` is the JSON Schema that describes a Model Context Protocol (MCP) tool's arguments. Under SEP-2106, a Final proposal created on 2026-01-06, the field keeps its requirement of `type: "object"`, because tool arguments are always objects. Beyond that one requirement, `inputSchema` accepts any additional JSON Schema properties. SEP-2106 records the design as accepted; the current MCP specification and changelog are authoritative for anything changed since.